**Showing a readable course name in a Claude Academy report**

A report of enrollments is easier to read with a name like "Claude Code 101" than with an ID like `acco_tk9do23ky8ac`. The Claude API supplies the course's present English name on each Academy Enrollment, but gives null if the organization is no longer offered that course, so report code has to handle a missing name. The field is `course_title`, returned by List Academy Enrollments. Claude Enterprise organizations call it with a `read:academy` Admin API key. Organizations with HIPAA readiness enabled and Claude Platform (Claude Console) organizations have no access.